A tutoring startup's dashboard turns workspace IDs into readable names with a lookup table built from the organization's workspace list. One ID in the cost rows never resolves, even though it has real spending attached.

The likely cause is the default workspace. In a Claude Console organization it has its own `wrkspc_` ID, and the Usage and Cost Analytics API (beta) reports that ID in `workspace_id`. The List Workspaces endpoint leaves the default workspace out unless the request passes `include_default=true`, so a table built from the plain listing lacks that entry.

To confirm, the developer passes the unfamiliar `workspace_id` to Get Workspace. The default workspace returns `"name": "Default"`. For a lasting fix, the job that builds the table calls List Workspaces with `include_default=true`.